When one parent organization in Claude or Claude Console already holds a company's domain, a second parent organization is unable to claim it. (A parent organization is the entity storing shareable single sign-on, or SSO, settings.) The hold belongs to the parent organization and not to the individual organizations linked beneath it, and it has to be established before anyone can configure SSO. The step that establishes it is domain verification.